Marcus administers developer tooling for a retail chain. His LLM gateway accepts Claude Code requests in the Anthropic Messages format and relays them to Amazon Bedrock through the Converse API. His engineers use Claude Code's auto mode, and he wants the check that runs on the server side to survive the trip through his gateway.

That check is auto mode's server-side classifier review, and it isn't supported through the Converse API. To keep it when a gateway accepts the Anthropic Messages format and forwards to Amazon Bedrock, the gateway must send the requests to one of two Bedrock destinations: the InvokeModel API or the Mantle endpoint.

Marcus therefore needs to repoint his upstream route away from Converse. If he picks InvokeModel, the gateway also has to ask for the review, using the `anthropic_beta` body field and keeping `safeguards` in the body.